**The "needs you to sign in again" result in Claude Code**

`MCP server "authtest" needs you to sign in again (run /mcp to re-authenticate)` is the tool result Claude receives, in place of data, when Claude Code calls a protected tool on a lazy-authentication MCP server the user hasn't signed in to. Such a server requires sign-in only for protected tools. The message appears, for example, when `claude -p` asks for orders with `--allowedTools mcp__authtest__get_my_orders` on a server added as `authtest`. Running `/mcp` in an interactive Claude Code session is the way to sign in.